An ordinary awaited call in the Anthropic TypeScript SDK resolves to parsed data, so `statusText` and response headers require an extra step. Most SDK methods return a promise of type `APIPromise`, and two methods on it expose the underlying `fetch()` `Response`: `.withResponse()` and `.asResponse()`.

```typescript
const client = new Anthropic();

const { response: raw } = await client.messages
  .create({
    max_tokens: 1024,
    messages: [{ role: "user", content: "Hello, Claude" }],
    model: "claude-opus-5-6"
  })
  .withResponse();
console.log(raw.statusText, raw.headers.get("X-My-Header"));
```

Keep your error handling in place around such code, since an error status from the Claude API makes both methods throw `APIError`.